Five models separate the two Microsoft Foundry lists for mid-conversation effort changes: Claude Fable 5.2, Claude Fable 5.1, Claude Mythos 5.2, Claude Mythos 5.1 and Claude Opus 5.6. Using any of them this way on Foundry calls for the ten-model hosting, Microsoft Foundry (hosted on Anthropic). The remaining five, Claude Haiku 5.5, Sonnet 5.5, Sonnet 5.6, Opus 5 and Opus 5.5, are also supported by Microsoft Foundry (hosted on Azure). On either hosting the Messages API feature, per-message effort, is in beta.